A moving-company estimate app has several workspaces on the Claude API, and only some use the company's own encryption key. A developer asks whether that key touches the alert addresses registered for the whole organization.

The answer depends on one workspace. Organization webhook endpoints, the URLs where Anthropic sends events about your organization (beta on the Claude API), are stored in the default workspace. A customer-managed encryption key, meaning a key held in your own key management service, applies to them if that default workspace uses it.

When it does, Anthropic encrypts three values with the key: `name`, `description` and the signing secret, which your receiver uses to verify deliveries. Other fields, such as `url`, are not encrypted with your key. On an endpoint created before the key took effect, each of the three values stays under Anthropic's key until a later request encrypts it.